Gamma, the presentation company founded in 2020, was set on a new path in 2022 by the widespread availability of image generators and large language models. Co-founder Jon Noronha described its earlier position this way: "We were in between product-market fit." By his account, people liked the product and there was clearly promise, but it lacked a really strong hook that would give people a reason to abandon something they knew well. Anthropic's customer story says that generative AI became that hook.